Hana, an organization Owner, has already registered four gateways so that Claude can reach different internal services from Slack. Two more teams now want Claude to get access tokens from their separate OAuth 2.0 servers, and she assumes those are counted on a different list.

They share one limit. In Claude Tag's federated agent access, an organization can register up to 5 gateways (connections where your own service verifies Claude's identity token on every request), and an authorization server's audience address counts as one of the 5. The audience address is the value in the server's **Issuer URL** field, or its token endpoint when that field is left empty.

With four gateways in place, Hana has room for one more address. Two servers with different audience addresses would bring the total to six, so she has to decide which team's server takes the remaining slot.